A helpdesk ticket router uses Claude Haiku 5.5 (`claude-haiku-5-5`) with thinking turned off and a routing tool that the model is required to call. The developer wants to try Claude Sonnet 5.6 (`claude-sonnet-5-6`) on the tricky tickets and needs a list of what will break and how pricing moves.

For Messages API code coming from Claude Haiku 5.5, three changes matter most. First, thinking can't be disabled on Claude Sonnet 5.6: a request that turns it off returns a 400 `invalid_request_error`, so the router omits `thinking` or sets its type to `"adaptive"`. Second, forced tool use returns an error, which rules out tool choice `any` and `tool` and leaves `auto` or `none`. Third, edits to earlier turns return errors, so everything before a thinking block that is sent back stays unchanged.

On cost, Claude Sonnet 5.6 has a higher price per token than Claude Haiku 5.5.